**I figured that once we adopt the `ant` CLI for Claude Managed Agents, it runs our sessions too and the Ruby code goes away. True?**

Not in the recommended setup. The work divides into two planes, each with its own owner. The control plane is creating and updating agents and environments; the `ant` CLI owns it, syncing version-controlled definition files with `ant apply`. The data plane is running sessions with the stored agent ID, and that stays in your application.

So your Ruby code keeps calls like this one, where `agent_id` and `environment_id` were saved earlier:

```ruby
session = client.beta.sessions.create(
  agent: agent_id,
  environment_id: environment_id
)
```

What leaves the Ruby code is the creation and updating of agents and environments, unless you must provision them programmatically.